The Functionize MCP plugin, offered in the Claude marketplace on claude.com, includes a connector named Functionize. This connector connects to `mcp.functionize.com`. It appears among the plugin's included components, alongside the plugin's skills, and the plugin as a whole is described as connecting Claude to the hosted Functionize MCP server.